`thinking` is also a block type in a Messages API response. Claude's reasoning shows up as thinking blocks and redacted thinking blocks, with summaries and signatures. By default the response omits the thinking text; `display` set to `"summarized"` fills each thinking block with a readable summary. This Python code prints it:

```python
client = anthropic.Anthropic()

response = client.messages.create(
    model="claude-opus-5-6",
    max_tokens=16000,
    thinking={"type": "adaptive", "display": "summarized"},
    messages=[{"role": "user", "content": "What is 25% off $120?"}],
)

for block in response.content:
    if block.type == "thinking":
        print(block.thinking)
```